**Q: How does switching between scenarios work in a model built with Anthropic's dcf-model skill?**

The dcf-model skill in the anthropics/financial-services repository uses a case selector cell, for example B6, holding 1 for Bear, 2 for Base or 3 for Bull. A consolidation column of INDEX or OFFSET formulas pulls values from the matching scenario block, and projection formulas reference that column. The recommended pattern is:

```
=INDEX(B10:D10, 1, $B$6)
```

The skill rejects IF statements scattered throughout the model, like this one:

```
=IF($B$6=1,[Bear block cell],IF($B$6=2,[Base block cell],[Bull block cell]))
```

Its stated reason is that the consolidation column centralizes the logic and makes the model easier to audit.